**A coworker told me Claude Duet launched with email and messaging support on every platform. Is that so?**

No, that overstates it. In its announcement of December 10, 2026, Anthropic said it was still working to add the ability to email and message Claude Duet, its proactive agent for work, on more of the platforms people use. That was described as work in progress, and Anthropic did not name the platforms or give a date. What the announcement did present as available was the app for iOS, Android, and Mac, plus the web version at claude.ai/duet, where you can message Claude Duet in one ongoing conversation.